**Writing upload validation for a Claude API integration. What goes on the allow-list for `media_type`?**

Four values, covering JPEG, PNG, GIF and WebP. In Python:

```python
ALLOWED_MEDIA_TYPES = {"image/jpeg", "image/png", "image/gif", "image/webp"}
```

For a base64 image, the value belongs in the `source` object of the `image` block, as in `{"type": "base64", "media_type": "image/webp", "data": image_data}`.

Consider showing users a notice about animated files. Claude's vision feature doesn't support animation and uses only the first frame, so anything that appears later in an animated image is left out of the analysis.